On the first day of his evening class for small-business owners, Dev gets the same request from half the room: a list of magic phrases that make an AI give better answers. One participant has already printed a page of them from social media.

Claude Academy's Teaching AI Fluency course anticipates this. Its lesson on the Description-Discernment loop says that students often arrive thinking about "prompt tricks", and that they need to develop a more sophisticated understanding of building genuine collaborative relationships with AI. The Description-Discernment loop is the course's name for the moment-to-moment craft of working with AI through sustained conversations that build shared context. Dev can treat the printed list as a common starting point and then shift the class toward longer exchanges, for example developing one business plan with the AI across several sessions.